**Q: Building a chat bot on Claude Managed Agents in Python. Each time someone kicks off a new job, what does my handler actually call?**

It calls `sessions.create()`, which starts a session: a stateful interaction with an agent that already exists. The agent comes from a setup step you run once, where `agents.create()` returns an ID that you save as `agent_id` in config, an environment variable or a database. The runtime pattern is `sessions.create(agent={type:..., id: ID})`, and the Python SDK also takes the ID directly:

```python
import os

session = client.beta.sessions.create(
    agent=os.environ["AGENT_ID"],
    environment_id=os.environ["ENVIRONMENT_ID"],
)
```

`agents.create()` stays out of the handler. The handler only reads the stored ID and passes it along.